CoCounsel is Thomson Reuters' AI platform for legal and tax professionals. It helps them synthesize expert knowledge and deliver comprehensive advice to clients. According to Anthropic's customer case study, Thomson Reuters, a large North American company in the legal industry, uses Claude in Amazon Bedrock as part of its strategy to power CoCounsel. The case study lists AWS as the partner and the Claude Platform as the product.